`retrieve(...)` on `client.messages().batches()` drives the polling loop for a Claude Message Batches API batch in the Anthropic Java SDK. Each pass sleeps, then assigns the freshly retrieved `MessageBatch` back to `batch` so that the loop condition sees the current state.

```java
while (!batch.processingStatus().equals(MessageBatch.ProcessingStatus.ENDED)) {
    Thread.sleep(60_000);
    batch = client.messages().batches().retrieve(batch.id());
}
System.out.println("Succeeded: " + batch.requestCounts().succeeded());
```

The pause in this example is 60 seconds. When the status reaches `ENDED`, the last line prints the number of successful requests.